**Q: What's the `contradicted_by` column for in the claude-for-manufacturing workbook? Most of my rows have it blank, but a few have a file name in it.**

In the plugin's consolidated dataset contract, `contradicted_by` is filled only on rows of mismatch class 6. It names the system and record showing that the missing activity did happen, with a value such as `quality_ncrs.csv NCR-2026-0141`. On every other row it is null.

When the column is set, the skill reading the dataset treats the record as an exception, described as "one-sided, contradicted by" the named record. The contract forbids reporting such a record as "Checked, nothing wrong".